Owen runs a small bakery and works with Claude on a long menu and pricing overhaul. His workaround so far has been to paste Claude's output into a separate file of his own after each round, and he wants to know what Claude itself offers before he builds more habits around that file.

One feature to check is live artifacts in Claude Cowork. Cowork is where people collaborate with Claude on shared workspaces and long-running tasks, which describes his overhaul, and it supports live artifacts. The exact name matters when searching for instructions: the Claude Help Center article is titled "Use live artifacts in Claude Cowork." Owen can read it and compare the feature with his copy-and-paste routine.